**Exporting for the Enterprise Admin Console from a read-only window**

A device whose managed profile sets keys outside the app-behavior group opens Claude Desktop's third-party inference configuration window as read-only, showing the deployed values. An export is still possible there. On Claude Desktop 4.23118.0 or a newer version, the window can produce a file that the Enterprise Admin Console imports. Look in the **Export** menu for **JSON config (redacted)**.